Volunteers sign up for shifts at an animal shelter through a PHP site, where Claude suggests tasks that match their availability. The webmaster writes a database row by hand after each Claude request, and the table has become a chore to maintain.

With OpenTelemetry tracing, the Anthropic PHP SDK can emit a span, a record of one operation, for every request that it sends. Composer installs the latest SDK together with Guzzle 7:

```bash
composer require "anthropic-ai/sdk" "guzzlehttp/guzzle:^7"
```

The shelter's site doesn't use the OpenTelemetry SDK yet, so it gets one more package, installed with a console exporter that prints spans:

```bash
composer require open-telemetry/sdk
```

That second command is unnecessary for a PHP application that already uses the OpenTelemetry SDK. The webmaster then registers a tracer provider, the object that creates spans, before the first request to be traced.